**`--tags` and `tags` for chat and session tag filters**

`--tags` in the `ant` CLI and `tags` in the SDK (csharp, go: `Tags`) carry a tag filter for Claude Platform's Usage and Cost Analytics API (beta header `analytics-usage-cost-2026-08-24`). To include chat and session tags, nest each key and its values under `claude_apps` (java, php: `claudeApps`; csharp, go: `ClaudeApps`):

```json
{"claude_apps": {"cost_code": ["CC-4410"]}}
```

The SDK and CLI still put these keys and values in the URL, so they can appear in request logs. The rules for project tag keys and values apply, including the maximum of 20 tag values per request.